**How Zoom Rooms Content scopes are built**

The Zoom plugin in the GitHub repository anthropics/knowledge-work-plugins is a Claude plugin for planning, building and debugging Zoom integrations. Its oauth skill includes a reference file, `partner-built/zoom-plugin/skills/oauth/references/granular-scopes.md`, which pairs Zoom API endpoints with granular OAuth scopes, the permission strings listed against each endpoint. Under the heading Zoom Rooms Content, the file covers two libraries: the Digital Signage library and the Zoom Rooms background image library.

Every scope in that table begins with `zoom_rooms:` and has four parts:

```
zoom_rooms:<action>:<resource>:<admin|master>
```

The resource part takes one of four values. Digital Signage endpoints use `digital_signage_library_playlists` or `digital_signage_library_contents`. Background image library endpoints use `background_library_content` or `background_library_folder`.

The action part depends on the library. Digital Signage endpoints are listed with only two actions, `read` and `write`. Adding, updating and deleting all fall under `write`, and the table contains no Digital Signage scope with an `update` or `delete` action. The background image library divides the same work four ways, for content and for folders alike: `read` to get or list, `write` to add, `update` to update and `delete` to delete.

The final part also follows the library. Each Digital Signage endpoint appears twice in the table, once with an `:admin` scope and once with a `:master` scope. Each background image library endpoint appears with an `:admin` scope only.

Two entries from the table show all four parts filled in:

```
zoom_rooms:write:digital_signage_library_playlists:master
zoom_rooms:delete:background_library_folder:admin
```

The first combines a Digital Signage resource with `write` and `:master`. The second combines a background library resource with `delete` and `:admin`.